**My JSON parser chokes on some tool call arguments from the Claude Compliance API's local session messages. What am I missing?**

Check the block's `truncated` flag before parsing. A `tool_use` block, which records a tool invocation requested by the assistant, has an `id` (a string or null), the tool's `name`, and `input`. The `input` value is a JSON-encoded string rather than an object, so it needs its own parsing step. When `truncated` is true, the string was cut mid-document and is not valid JSON.

To get more of the arguments, request the server maximum of approximately 1 MiB instead of the 10000-byte default:

```
GET /v1/compliance/apps/sessions/local/{local_session_id}/messages?tool_use_input_max_bytes=-1
```